One configuration problem can produce two different labels on the risk detection page of a self-hosted Claude Managed Agents console. Take a server where `inference.provider` is `gateway`, a setup that stops the check. With a completed check in its history, the page displays **Failed**, whose tooltip can attribute the stop to the setup. Otherwise it says "Last check couldn't start". The server log explains why in both situations.